**Q: When an agent in a workflow run errors out, how will whoever reads the final report know that an item got skipped?**

Ask for that in the system prompt. In Claude Managed Agents (beta), the agent writes each dynamic workflow from what its prompt says, so failure handling is something you spell out there. For a contract reviewer the line is:

```text
One agent failing must not fail the run. List a contract whose agent failed as not covered.
```

The first sentence keeps a single failed agent from taking down the whole run. The second makes the gap visible, so a reader can tell a contract that was never reviewed from one that came back clean. Swap in your own noun for other domains, as in "List a source whose agent failed as not covered."